A tutoring platform's agent never needs to run shell commands. To keep it from doing so, the developer made every shell call wait for approval and wrote a small loop that rejects each one. The agent still has the tool and keeps attempting to use it.

The workaround uses the wrong control. In Claude Managed Agents (beta), a permission policy controls when an enabled tool runs. Under `always_ask` each call waits for your approval, under `auto` the server decides to allow, deny or ask, and under `always_allow` calls run without a check. In all three cases the tool remains enabled and part of the agent.

To remove a tool from the agent entirely, disable it. For the tutoring agent, that means disabling `bash` in the agent toolset and deleting the rejection loop. Permission policies remain the right setting for tools that the agent should keep.